**I'm new to all this, and my manager asked me to plan our firm's very first production AI agent. I assumed we should keep it small and tackle just one job before trying anything bigger. Is that the right instinct?**

Yes, that matches Anthropic's advice. Its financial services guide to building autonomous AI agents, in a chapter on architecture patterns for institutions implementing Claude in Bedrock, describes a single-agent deployment model: a pattern that concentrates on one specific use case. The guide calls it "Perfect for your first production agent" and advises, "Start here to prove value before scaling." The pattern it offers for scaling up is multi-agent orchestration, where specialized agents collaborate on more complex problems.